Explaining in plain English what a company does, how it earns money, whom it sells to, where it operates and how large it is takes 3-4 paragraphs on a single page, alongside a business model diagram of how the company creates value. That page is the Company Description, which opens "Company 101", the label for pages 8-19 in the Equity Research Initiation Report Template of the initiating-coverage skill in Anthropic's anthropics/financial-services repository.